`claude-fable-5-2`, the identifier for Claude Fable 5.2, is the model to pick in a Claude Managed Agents agent config when the job is among the hardest long-horizon work. It is the exception and not the starting point. The recommended default for an agent is `claude-opus-5-6`. The model is one part of the reusable, versioned agent config, alongside the tools, skills and system prompt.